A bookkeeping assistant built on the Claude API refuses to work for one small business. The engineer retrieves that customer's user profile, the Claude Platform record whose ID travels with the customer's requests, and sees an `enforcement_status` of `unrestricted` with an empty `enforcement_actions` list. He wonders whether a refusal is even possible in that state.

It is possible. The value `unrestricted` means only that the profile shows no open enforcement action, such as a restriction or ban. Anthropic can still refuse a request carrying the profile's ID for a reason that the enforcement fields don't show.

His next step is to ask Anthropic about the refused request, and the question should include two identifiers: the request ID of the refused call and the user profile's `uprof_` ID. Logging both values for every failed call makes them easy to supply.